To prove that its framework catches lies and does more than confirm truths, Anthropic's Verifiable React workshop sample (anthropics/cwc-workshops) includes an adversarial fixture, or probe, that fails by design. Its name is `TodoStats/inconsistent-counts`. A second probe tests behavior at the feature surface of the todo app: whitespace is driven through the real form, and the assertion is that the count stays unchanged. That one is called `todos.feature/whitespace-submit`.